**Q: We're deciding which Zoom Video SDK Windows sample to start from. Did any of them come through the review as ready to ship untouched?**

None did. The production quality review in the UI Integration Guide for Zoom Video SDK Windows, part of the partner-built Zoom plugin in Anthropic's knowledge-work-plugins repository, gave all four samples the same verdict: quality "Good", and production ready "Yes (with fixes)". The samples differ only in how many minor issues the review counted. It found 4 in the Win32 sample, 4 in the C++/CLI Wrapper, 3 in the WinForms sample and 4 in the WPF sample, so WinForms had the fewest.